Every few minutes, a cron job at a car rental company builds a signed token, trades it at the fleet system's login server for an access token, and saves the result so Claude can check vehicle availability. The developer would like to retire that job.

Claude Tag can perform the trade itself. Add a credential of type `oauth2_jwt_bearer` to the Claude Tag Bundle. A credential is a stored secret that Claude Tag applies to Claude's matching requests. For this type, Claude Tag signs a JSON Web Token (JWT) using RS256, exchanges it for an access token following RFC 7523, and places the access token in the `Authorization` header. Any `Authorization` header that Claude sent on a matching request is removed.

The credential is created through the Claude Tag API, which is in beta and open only to Claude Enterprise organizations.